# Questions about surprising values in Get Connector Usage

These answers cover `GET /v1/organizations/analytics/connectors`, the Claude API endpoint that reports connector usage to Claude Enterprise organizations through an API key with the `read:analytics` scope.

**Why don't the two authentication counts add up to the number of users?**
`managed_auth_distinct_user_count` (users on an organization-managed credential) and `individual_auth_distinct_user_count` (users on their own credential) do not partition the users. A person whose requests used both kinds on one day is counted in each, and a person whose requests used no stored credential is missing from both.

**Does a null in those fields mean nobody used that credential type?**
No. A bucket with no users shows 0, which happens when credentialed requests or managed-token mint events (provisionings of a managed credential for a user) were observed and attributed, so that both fields populate. Null appears when managed-auth reporting is not enabled for the organization, when the value cannot be attributed to the row, when neither credentialed requests nor mint events were seen that day, or when the day precedes 2026-07-01. Earlier days were not backfilled.

**Is a high `unclassified_call_count` a fault?**
Unclassified calls are common. The field counts tool calls with no trusted read-only annotation, which the MCP spec leaves optional and which is discarded while connector access controls are active. The number indicates how much of the day's classified activity the read/write split covers.

**Why is `chat_cowork_unified_metrics` absent?**
The field is omitted where Chat and Cowork unified is not available. That feature brings Cowork's features inside claude.ai chat. When present, the field reports connector use recorded while members had the feature on, separated into chat conversations and Cowork sessions, and in date-range mode a count that cannot be computed is null.